**`disable_parallel_tool_use` inside `tool_choice`**

`disable_parallel_tool_use` is a field of the Claude API's `tool_choice` object. Set to true alongside `type` and `name`, it restricts a forced tool request to exactly one tool call. In the Anthropic Python SDK:

```python
tool_choice={
    "type": "tool",
    "name": "print_sentiment_scores",
    "disable_parallel_tool_use": True,
}
```

Without it, forcing a tool still allows calls to other tools in the same turn. The forced form is accepted by Claude Haiku 5.5 and rejected with a 400 by Claude Opus 5.5, Claude Sonnet 5.5 and Claude Fable 5.1.